Cost per task is the most important metric for Claude Code spend, according to Anthropic's October 27, 2026 article on managing Claude Code costs on Google Cloud. The article states that price per token does not give the full picture. It adds that cost per task can be monitored and analyzed by tracking usage.